One KMS key encrypts everything in an Enterprise Frontier Safeguards (EFS) Amazon S3 bucket for Claude, retained data included, so staff who read transcripts and review files should get S3 access to those folders alone: `transcripts/`, `review-cases/`, `review-responses/`, `review-summaries/` and `review-notices/`. Nothing the Terraform setup created has to change, as the grants live in each user's IAM policy. Reading older versions adds `s3:GetObjectVersion` and `s3:ListBucketVersions` under identical limits. The base set is `kms:Decrypt` on the key, `s3:ListBucket` with an `s3:prefix` condition, and `s3:GetObject`.